**Q: I'm a bit nervous letting an AI edit my spreadsheet. What stops it from writing over cells I've already filled in?**

Claude for Excel includes overwrite protection. Before overwriting existing data, Claude warns you, which is meant to avoid accidental data loss.

There is a related safeguard: when Claude proposes a risky operation, you are asked to confirm before it runs. Read those confirmations carefully, especially when the file came from an external source, since such files can contain hidden instructions that try to trigger destructive actions. Always review the changes before finalizing your work, and use the add-in only with spreadsheets you trust.